When Claude Tag calls Sentry's HTTP API to pull errors and stack traces, the call needs Claude's Sentry credential. That credential is added outside the sandbox, at the network boundary. The component that performs this injection for the Sentry connector is called the Agent Proxy, and it supplies Claude's own credential rather than a person's.